"Where do I find yesterday's version?" asks the coordinator of a beekeeping co-op, after Claude reworked the script that calculates each member's share of the honey harvest. The developer had assumed an earlier copy existed somewhere and had built nothing to keep one.

With Claude's text editor tool (`str_replace_based_edit_tool`), backups are the application's job. The tool runs client-side, and the `text_editor_20250429` version, released on April 29, 2025 for Claude 4, removed the `undo_edit` command. The application should therefore copy a file before it lets Claude edit it, particularly when the file is important or production code such as the harvest script.

Location matters as well: the directory that holds the copies should sit outside every directory Claude is able to edit. If Claude works in the co-op's project folder, the backup directory goes somewhere beyond that folder.